The Python call `client.beta.prompt_caching.messages.create(**params)` can fail with `AttributeError: 'Beta' object has no attribute 'prompt_caching'`. Two situations typically lead to it: the Anthropic Python SDK was upgraded, or the code came from an outdated example. Prompt caching for the Claude API is available on `client.messages` without the beta prefix, so the fix is a change of method.

```python
# Can raise the AttributeError
client.beta.prompt_caching.messages.create(**params)

# Correct call
client.messages.create(**params)
```